Lena, the Claude marketplace plugin by Extuitive for paid social on Meta, has twelve listed tools beyond those for creating Meta objects, estimating reach and handling uploads:

```
get_meta_insights
get_meta_actions
get_meta_ad_config
get_meta_ad_identities
get_meta_audience
list_meta_audiences
list_meta_objects
list_ad_accounts
list_organization_members
describe_creative
get_brand_research
contact_support
```

Seven of these have Meta in their names, while the remaining five refer to ad accounts, organization members, creative, brand research and support.